**I assumed Claude Platform has just one compaction feature. Now a colleague mentions "on-demand" and "threshold". Did one replace the other?**

Neither replaced the other, and both are supported side by side. Each one summarizes older conversation context, and the difference is who determines the timing. Under threshold compaction (beta), you set a token threshold on your normal requests, and the Claude API writes the summary automatically when input tokens reach it. Under on-demand compaction, you as the developer decide when the summary is written. So if you want the token count to drive things, look at threshold compaction. If you want to choose the moment yourself, look at on-demand compaction.